Hoping to cut costs, a developer at a used-car marketplace writes a proxy plugin that marks three spots in each model request for caching. The listing-description agent, which runs on a self-hosted Claude Managed Agents server behind that proxy, then fails on some turns and succeeds on others.

Those marks are `cache_control` breakpoints, and a model gateway has very little room to add them. The limit depends on how the server reaches the gateway:

* With the default `anthropic` provider and `ANTHROPIC_BASE_URL` set to the gateway's address, the gateway adds no breakpoints.
* With `inference.provider` set to `gateway`, the gateway adds at most one.

A gateway that adds more can cause some turns to fail. The marketplace's server keeps the default provider, so the developer turns the plugin off for this traffic. With the `gateway` provider, the plugin would have to drop from three breakpoints to one or none.